A small auto insurer's developer has a persona prompt, a quote tool and a chat history, and needs to know where each goes in a Python request to Claude.

Anthropic's customer support chatbot example sends them together in one Claude API call. It imports `IDENTITY`, `TOOLS`, `MODEL` and `get_quote` from its `config.py`. `IDENTITY` serves as the system prompt, `TOOLS` is the list of tool definitions, `MODEL` is `"claude-opus-5-6"`, and `get_quote` is the local function behind the quote tool.

```python
from config import IDENTITY, TOOLS, MODEL, get_quote

# inside ChatBot.generate_message(self, messages, max_tokens)
response = self.anthropic.messages.create(
    model=MODEL,
    system=IDENTITY,
    max_tokens=max_tokens,
    messages=messages,
    tools=TOOLS,
)
```

Here `self.anthropic` is an `Anthropic()` client. The caller passes the stored conversation as `messages` and sets `max_tokens=2048`. Because this call sits in a single method, the first request and the follow-up after a tool result share the same model, system prompt and tools.